**Reading resourceParameter in main.log**

The text `resourceParameter: 'not sent: oauth.omitResource is true for this server'` on the `opening authorize URL` line of Claude Desktop's `main.log` confirms that a device applies **Omit resource parameter** to a managed MCP server. To produce the line, start a sign-in on a device not yet connected to the server: under **Plugins**, find it in **From your organization** and click **Add**, then look once the system browser opens. When the value differs or is missing, restart the app so the configuration update loads. Also check the installed version against the `omitResource` release in the configuration changelog.